`pending_configuration` is the Admin API status of an External Storage that has been registered and not yet activated. An External Storage is Anthropic's record of your customer-owned bucket for Enterprise Frontier Safeguards (EFS, in beta). The Claude Console displays this status as Needs setup under **Storage destinations**. Activation changes it: an activated bucket that no workspace uses has the status `available`, which the Console words as Ready.